**Q: What's the least I can configure to get parallel delegation in Claude Managed Agents? I'd like to try it before designing a whole team.**

Put the agent in its own roster. In Claude Managed Agents (beta), the roster is the list of agents a coordinator may delegate to, and the smallest useful one has a single entry, `{"type": "self"}`, inside the agent's `multiagent` block. That is the recommended first step. Cheaper worker agents come afterward.

In Python, pass this to `client.beta.agents.create`:

```python
multiagent={"type": "multiagent_20261001",
            "subagents": {"type": "enabled", "predefined_agents": [{"type": "self"}]},
            "workflows": {"type": "enabled"}}
```

Use it when the work splits into independent pieces, such as several sources or many files. It isn't meant for copies that redo or grade the same answer, because each extra pass multiplies the cost of every answer.